A doctoral student in astronomy received a key for an archive and wants to store it, but the archive doesn't appear among the sites he can pick.

Claude Science (beta, paid Claude plans) saves API keys only for sites listed in **Settings > Capabilities > Credentials**. To get a missing site listed:

* Add or turn on the plugin that covers the site.
* Allow the site if it's waiting for approval after a plugin update.
* Remove the site from the allowed websites.

On Team and Enterprise plans, an Owner allows the site and removes it from the allowed websites. If no plugin lists the archive at all, he can't save a key for it. Some services offer another route: signing in through a connector instead.